Night-shift agents hand tickets to the morning crew, and their supervisor, Owen, wants each handover note laid out the same way so that nobody hunts for the urgency or the owner.

The ticket-triage skill in Anthropic's customer-support plugin, in the repository anthropics/knowledge-work-plugins, supplies a fixed output template. It opens with a one-line issue summary, the category, the priority with a brief justification, and the product area. Five sections follow. In outline:

```
## Triage: [One-line issue summary]

**Category:** [Primary] / [Secondary if applicable]
**Priority:** [P1-P4] — [Brief justification]
**Product area:** [Area/team]

### Issue Summary
### Key Details
### Routing Recommendation
### Suggested Initial Response
### Internal Notes
```

The Issue Summary runs 2–3 sentences on what the customer is experiencing. The Routing Recommendation names a team or queue and gives brief reasoning, so Owen's morning crew can see both where the ticket should go and why.